**`deleteMeeting(meetingId, notifyHosts = true)`** is the example function for removing a Zoom meeting in the meeting-automation guide of the partner-built Zoom plugin for Claude, kept in the anthropics/knowledge-work-plugins repository. It uses axios to send an HTTP DELETE to `https://api.zoom.us/v2/meetings/{meetingId}`, authenticated with an `Authorization: Bearer {accessToken}` header. The second argument, `notifyHosts`, becomes the `schedule_for_reminder` query parameter, and in this example it is `true` unless the caller passes another value.

```javascript
async function deleteMeeting(meetingId, notifyHosts = true) {
  await axios.delete(
    `https://api.zoom.us/v2/meetings/${meetingId}?schedule_for_reminder=${notifyHosts}`,
    { headers: { 'Authorization': `Bearer ${accessToken}` }}
  );
}
```